**Q: Beginner here. I saw `workspace_id = "wrkspc_..."` in someone's Anthropic provider block. Do I need it, and where does that value come from?**

It's optional on the Claude API. In the Anthropic Terraform provider it sits beside the required `organization_id`:

```hcl
provider "anthropic" {
  organization_id = "00000000-0000-0000-0000-000000000000"
  workspace_id    = "wrkspc_00000000000000000000000"
}
```

Copy the ID from Workspaces in the Claude Console.

Think of the argument as a check. Your credential determines which workspace the provider acts in, and if that workspace differs from `workspace_id`, the provider stops with an error. One kind of credential behaves differently: a personal or service account key scoped to the organization acts in the workspace that `workspace_id` names, and the provider errors if the key can't use it.